Unrelated companies show up when a domain lookup in Common Room's Prospector uses the `like` operator, according to the prospect skill in the partner-built Common Room plugin. An exact match avoids that problem. In a lookalike search, for example, where the reference company isn't in Common Room, the skill tells Claude to query `ProspectorCompany` with `groupWebsite` `eq` the domain.